**A grant officer with a mixed folder of files**

Marisol reviews grant applications that arrive as Word files, PDFs, a CSV of budget lines and one Excel workbook. Her habit has been to open each file, copy its contents and paste them into Claude, on the assumption that only plain text works.

File uploads make most of that copying unnecessary. Claude takes ten document types as uploads: PDF, DOCX, CSV, TXT, HTML, ODT, RTF, EPUB, JSON and XLSX. Her Word files (DOCX), PDFs and CSV can be attached as they are.

The Excel workbook carries one condition. An XLSX file can be uploaded only when code execution and file creation is enabled in her account. She needs to turn that on first, and then the workbook can be attached alongside the other files.